**Q: Claude Code just showed "the hooks worker was lost with my-mod's event hook in flight". Is my install broken?**

The message points at a mod, so look there first. Its general form is `the hooks worker was lost with <mod>'s <event> hook in flight`, where `<mod>` is the mod's name and `<event>` is the event whose hook was running when Claude Code lost the hooks worker. The remedy is to fix the named mod. One possible cause is that the mod itself crashed the hooks worker, which Claude Code describes with the wording `it crashed the hooks worker`. That is only one cause, so don't assume a crash before you have examined the mod and the hook named in the message.